**Is there a way to tie a Claude Code skill to certain files, say only our TypeScript sources and tests?**

That's the job of `paths`, a `SKILL.md` frontmatter field holding glob patterns for the files that activate the skill. Supply a comma-separated string or a YAML list, using the same pattern format as path-specific rules.

```yaml
---
name: ts-conventions
description: TypeScript conventions for this codebase
paths:
  - "src/**/*.ts"
  - "tests/**/*.ts"
---
```

Write the patterns relative to your primary working directory, and be aware that some cases use Claude's current directory instead. Command files in `.claude/commands/` don't accept `paths`, so the field requires a skill.